The inventory reports that Anthropic's `maintenance` role fetches with `s3:GetObject` from an Enterprise Frontier Safeguards (EFS) customer-held bucket are put there by Amazon S3 itself. The write passes the policy only if `aws:SourceAccount` names the account that owns the bucket, `aws:SourceArn` names the bucket, and `s3:x-amz-acl` equals `bucket-owner-full-control`. Even then, `s3.amazonaws.com` may call nothing but `s3:PutObject`, and only on `inventory/*` and `safeguards-data/inventory/*`. The bucket policy statement that sets these limits is `S3DeliversInventoryReports`.